Creating a free account at claude.ai is enough for a learner who wants to practice with Claude, Anthropic's AI assistant, during the exercises. Getting started costs nothing, and none of the course activities depend on a paid subscription. These terms apply to the Claude Academy course titled "AI Fluency: Framework & Foundations".